**Finding the list of Zoom Chatbot API endpoints**

A developer who is planning, building or debugging a Zoom integration with Claude may need a dependable list of the endpoints that the Zoom Chatbot API offers. The partner-built Zoom plugin for Claude, kept under `partner-built/zoom-plugin` in Anthropic's `knowledge-work-plugins` repository on GitHub, supplies one. It is presented as the authoritative endpoint inventory for Chatbot and mirrors the OpenAPI document published on the official Zoom API Hub. That inventory sits among the references of the plugin's rest-api skill, in the file named `chatbot.md`.